Accretion/dilution analysis needs more detail on the buyer than on the company being bought. A target is described by its name, share price and share count if public, last- and next-twelve-month (LTM and NTM) EPS or net income, and enterprise or equity value. The acquirer needs its name, current share price, shares outstanding, GAAP and adjusted LTM and NTM EPS, P/E multiple, pre-tax cost of debt, tax rate, balance sheet cash and existing debt. Claude is told to collect these items in Step 1 of the merger-model skill in Anthropic's anthropics/financial-services repository.